**Q: Ten years in this domain, and I can spot a bad answer by eye. How far does that get me when trimming Claude API spend?**

It gets you through the free wins and no further. If your own manual review is the only check available, it can gate the levers that lower cost without lowering output quality: prompt caching, input, loop and output hygiene, and batch processing. Manual review never clears a tradeoff lever, such as lowering effort or changing the model. Those levers change what the model can do, and overshooting costs quality. To apply one in Claude API cost optimization you need an eval that covers the affected workload, and a minimal eval can unblock it.